A gardening-advice app should remember each user's plants from season to season. The developer also wants notes about abandoned gardens cleared out so that old files do not pile up, and she assumes she must find an expiry setting somewhere on the platform.

With Claude's memory tool, which keeps information across conversations in files under `/memories`, that decision belongs to her own code. Memory storage is client-side, so the developer controls data retention for the memory files. On `/v1/messages` with the `memory` tool, Claude only requests operations; her application runs them against storage she chooses and returns a `tool_result` block. To keep the store tidy, she can periodically delete memory files that have not been accessed in a long time, track file sizes, and cap how large a file can grow.